A developer at an inventory-forecasting company is writing a monthly report on how much Claude each retail customer used. Those retailers pay through Linked billing in Claude Platform OAuth (beta). Before writing the script, he has to decide what it authenticates with.

Per-customer usage comes from the Usage and Cost Analytics API, which reports on each user profile, the record an app creates to link a customer. This API is called with an Admin API credential. Two kinds fit, for example: an OAuth access token that carries the `org:admin` scope, or an Admin API key.

He gives the reporting script one of these and keeps it apart from the app's operator service account, which handles status checks and billing customers' requests. That account's federation rule grants `workspace:developer` by default, not `org:admin`, so it isn't the credential to use for reading usage.